**Descript in the Claude marketplace**

Descript is listed as a plugin in the Claude marketplace, at claude.com/marketplace/plugins/descript-descriptinc. The listing describes it as "a video and podcast editor you direct from Claude." In practice, the user tells Claude what edit they want, such as cleaning up a podcast episode, and Descript does the editing work. The listing page carries an "Add to Claude" link.